**Q: Can I see how far along a Claude batch is, and how many requests failed, without going through every result?**

Look at `request_counts` on the batch object. In the Claude Message Batches API this field tallies the batch's requests, with counts such as `processing`, `succeeded` and `errored`. While you poll, `processing` shows how much work is still in flight. Once `processing_status` is `"ended"`, `succeeded` and `errored` summarize how things turned out. With the TypeScript SDK, where `client` is an `Anthropic` instance and `messageBatch` is the batch you created:

```typescript
const batch = await client.messages.batches.retrieve(messageBatch.id);
console.log(`Processing: ${batch.request_counts.processing}`);
console.log(`Succeeded: ${batch.request_counts.succeeded}`);
console.log(`Errored: ${batch.request_counts.errored}`);
```